`effort` at `low` is a strong option for cost-sensitive computer use loops on Claude Sonnet 4.6 and Claude Opus 4.6 with the `computer_20251124` tool, a version that requires a beta header. In Anthropic's internal benchmarking on these models, `low` uses fewer output tokens than disabling thinking entirely. The reason is that fewer mistakes mean fewer retries.